**Researching past fundraising events with Claude**

Planning the next gala, comparing how events performed or looking into earlier activities all start with event records in Raiser's Edge NXT. Given an event's name or a keyword, Claude can find matching fundraising events and report when they took place, where they were held and how much they raised. A user might ask for events titled 'Annual Gala' with attendance and funds raised. The capability is called event discovery, and it belongs to Claude's Blackbaud connector.